Importing results into Benchling, STARLIMS or LabWare (the LIMS products the guide names), analyzing them in Excel or as CSV, loading them into a database, and glancing over them quickly all call for a flat table. ASM, the JSON format for instrument data, carries rich meaning but stores it as a hierarchy. That mismatch is why the instrument-data-to-allotrope skill in Anthropic's Bio-Research plugin includes a flattening guide that converts ASM into 2D CSV.